**Same history, different row: two sessions added to projects late**

Take two sessions that ran without a project in November 2026. When the data was last calculated, one sat in a project with a `claude_proj_` ID and the other in an upgraded project with a `chan_` ID. The first session's November usage can be listed under its project, while the second session's is in the rows with no project. The ID prefix makes the difference, and it matters only for unassigned usage from before December 15, 2026 (UTC). This applies to Claude Platform's Usage and Cost Analytics API reports by project, in beta with the header `analytics-usage-cost-2026-08-24`.